**How does Claude Tag handle attachments? Does it only understand screenshots, or can I send a spreadsheet too?**

You can send a spreadsheet. Claude Tag, Claude working in a Slack workspace, treats attachments in two ways. Images and PDFs it reads directly. Any other file type, such as a spreadsheet, code, an archive or a document, goes into Claude's working files, and Claude opens it from there when the task calls for it. Size limits differ by type: about 3.75 MB per image, 5 MB per PDF and 100 MB per other file, with at most 5 files per message.